**Is the end goal of agentic coding to get people out of the process?**

Not according to Anthropic's 2026 Agentic Coding Trends Report. The report concludes that the key to success lies in understanding that the goal isn't to remove humans from the loop. The goal it states is "to make human expertise count where it matters most." That conclusion fits the report's account of current practice, in which more routine coding tasks can be delegated to AI while humans still review the code, an arrangement it calls highly collaborative rather than "fully delegated."